Turning fast mode on for the first time in a retry is not compatible with redeeming a Claude API fallback credit token, the beta token that comes with a refusal. Turning it off is fine. Keeping it depends on the target: a fallback model with fast mode can receive it, and one without fast mode can't. The request field that these three cases govern is:

```json
{"speed": "fast"}
```